A freelance developer has been hired to add customer support to a furniture retailer's iPhone app, and she wants to know which basic building blocks to look up before reading any documentation. The retailer uses Zoom Contact Center, so she opens the iOS reference map in the contact-center skill of the partner-built Zoom plugin, a Claude plugin kept in Anthropic's knowledge-work-plugins repository.

The map names four core types of the Zoom Contact Center iOS SDK (software development kit):

- `ZoomCCInterface`
- `ZoomCCContext`
- `ZoomCCItem`
- `ZoomCCCampaignInfo`

All four start with the prefix `ZoomCC`. The map lists them under their own heading, apart from the service protocols and delegate protocols. It gives names only, so she takes these four names to the map's primary references for detail: Zoom's online iOS documentation and the headers packaged in the iOS SDK zip.